**Can I use `BaseTool` or `BaseModel` classes in a Ruby batch?**

*I already have tools and schemas written as `BaseTool` and `BaseModel` classes for the Claude API Ruby SDK. I assumed I could drop those classes straight into a Message Batch request. Can I?*

A Message Batch request won't take them. Each request in a batch has a `params` hash holding its message parameters, and those `params` accept neither a `BaseTool` nor a `BaseModel` class. Pass plain hashes instead.

You don't have to rewrite the schemas by hand. Call `.to_json_schema` on the class to get its schema:

```ruby
schema = MyModel.to_json_schema # MyModel is your own BaseModel class
```

Use that schema in the hashes you build for `params`, then submit the requests with `client.messages.batches.create`.